A sales-email assistant's team deliberately altered a conversation in a test, and the Claude API reported nothing. They need a list of things to inspect.

Their test was the `--self-test` of `drop_block_probe.py`, the probe for preserved thinking, and it printed `NOT WIRED`. That means the check tying a `thinking` block to its preceding conversation did not run for the request. The possible causes include:

- A wrong model id. The check applies only to models with preserved thinking, such as Claude Fable 5.2 or Claude Opus 5.5.
- A platform that lacks the binding controls.
- A missing beta header (the value is `thinking-binding-controls-2026-08-01`).
- A misspelled field.
- A gateway or proxy that drops the `anthropic-beta` header or the `block_binding` field.

The team fixes the cause and reruns the self-test before measuring anything.